The `stakeholder-summary` skill in Anthropic's commercial-legal plugin (claude-for-legal repository) puts a short escalation reconciliation block in the summary, above the checklist and below the catch paragraph, which is the paragraph telling the stakeholder what they need to know. N is the number of approvers the review named and M is the number routed. The template is:

```markdown
**Escalation status:** [M] of [N] escalation targets routed. The following have not been routed and require action:
- [Approver name] — [one line on the finding that named them]
- [Approver name] — [one line]
```